**IT says they rolled out Claude for Excel to everyone, but I don't see it. Where do I turn it on?**

After an admin deploys Claude for Excel, each user still activates the Claude add-in in Excel, and the menu depends on your platform. On a Mac, go to Tools, then Add-ins. On Windows, go to Home, then Add-ins. Activate the Claude add-in from there, sign in, and you can start working with your open workbook. Microsoft's deployment guide for add-ins, which your admin can share with the team, also covers the activation steps.